**The `web_fetch_20250910` tool definition**

`web_fetch_20250910` is a version of the web fetch tool in the Claude API beta Messages endpoint (`POST /v1/messages`). Its definition consists of that `type` and the name `web_fetch`. Ten optional fields can be added: `allowed_callers`, `allowed_domains`, `blocked_domains`, `cache_control`, `citations`, `defer_loading`, `max_content_tokens`, `max_uses`, `strict` and `url_sources`.

```json
{"type": "web_fetch_20250910", "name": "web_fetch"}
```